Haruto maintains a generator that builds his company's default Claude Code configuration from a long list of rules, many containing Japanese folder names. The file keeps growing, and his pre-upload check simply looks at its size on disk.

That check measures the wrong thing. The `settings` document sent to `POST /v1/organizations/claude_code/managed_settings/rbac_group_default`, the Claude API endpoint that sets the default Claude Code managed settings, can be at most 1 MiB. The size is measured as compact JSON with non-ASCII characters written as Unicode escapes. Haruto's check should serialize the document compactly, escape the Japanese characters as Unicode escapes, and compare that result against 1 MiB. Among the endpoint's HTTP 400 error codes is `settings_document_limit_exceeded`.

The endpoint is in the Claude Code Managed Settings API, a beta for Claude Enterprise organizations only. Calls need `anthropic-beta: ce-claude-code-managed-settings-2026-10-06` and an organization-level Admin API key scoped `write:claude_code_managed_settings`.